**When an MCP tunnel correction involves no setup run**

Some Claude Enterprise MCP tunnel installs receive a corrected domain or ID without any run of the setup component, which is the part that stores those values at its first run. These are the installs that use a server certificate you supplied yourself. If you deployed the tunnel with `kubectl apply`, there is nothing to look up, because such an install is always on the own-server-certificate option. Research preview tunnels need release 3.0.0 or later before this guidance applies.